**I'm fairly new to this and mostly look after content in Salesforce CMS. Does Cirra AI's Salesforce Admin plugin for Claude do anything for someone like me?**

It does, through a skill named sf-cms, which the Claude marketplace listing for Cirra AI Salesforce Admin calls a "Salesforce CMS content expert." For CMS managed content, sf-cms is meant to be used when you want to create, update, clone, publish, unpublish, tag or search items. The skill also handles the structures around that content: it manages CMS workspaces (also called spaces), folders and channels. Publishing an item, pulling one back, or managing a workspace's folders all fall within what sf-cms is described as covering.